Camille manages a bakery and wants a script to post plain daily totals to her workspace, then show them on a kitchen screen, without spelling out every formatting option. Notion stores most text as an array of rich-text objects, and the notion-api skill in the claude-tag-plugins repository gives the minimal form for writing it:

```json
[{"text": {"content": "..."}}]
```

This short version works because `type` defaults to `text` and annotations, such as bold or italic, default to off. When reading text back, the skill recommends `plain_text` for display, which suits the kitchen screen. If Camille later needs the structure, such as knowing which words are bold, she reads `.text.content` together with `.annotations` instead.